"Can a different model write the summaries?" asks the developer of a craft brewery's batch-planning assistant, which chats on Claude Opus 5.5 and keeps recent turns after each summary.

The answer depends on which server-side compaction the Claude API performs. Threshold compaction writes its summary with the model named in the request, here Claude Opus 5.5. An on-demand compaction request (beta `compact-2026-09-04`, whose availability should be checked first) can name another supported model.

That freedom has a condition tied to preserved thinking, the check that matches each `thinking` block to the conversation that produced it. Thinking in the kept turns stays valid only if every compaction request since it was produced ran on a model with preserved thinking. A single compaction on a model without it breaks the condition. Picking a supported summarizer that has preserved thinking protects the kept turns' reasoning.